One company in a reviewer's peer table trades at a ratio far above the rest, and it is dragging the average upward. She needs a defensible way to pick a single figure. For this step of trading comparables analysis, the valuation reference of the initiating-coverage skill (equity-research plugin, Anthropic's anthropics/financial-services repository) advises four adjustments to the comparable company table. She should remove outliers, typically those more than 2 standard deviations away. She should consider using the median instead of the mean, because the median is less affected by outliers. If some comparable companies are more comparable than others, she can weight their multiples. Finally, she adjusts for differences in growth, margins and risk. The reference's sample table reports a median row, including 11.0x for EV/EBITDA.